For context retrieval to draw on a particular Amazon Bedrock knowledge base during a chat, Anthropic's Claude Customer Support Agent app has to be told that knowledge base's ID and name. A developer supplies them as an object in place of this placeholder:

```typescript
{ id: "your-knowledge-base-id", name: "Your KB Name" }
```

Such objects, one per knowledge base and as many as needed, go into an array typed `KnowledgeBase[]`. That array is named `knowledgeBases` and is edited in the file `ChatArea.tsx`.